A QA engineer wants to see how a Claude Code mod behaves when it can't read a file. In his test he makes the fake file reader throw an exception to simulate the failure.

Throwing is the wrong tool. In a test run with `claude plugin test`, the fake is a stub, a function registered with `on` that answers in Claude Code's place, and a stub that throws is skipped. To fail a call whose stub normally returns `{ value }`, such as `$.fs.read`, the stub returns `{ deny }` with a reason, which makes the call reject in the mod:

```typescript
on('fs.read', () => ({ deny: 'the reason' }))
```

The mod's `$.fs.read` call now rejects, and the test can check what its error handling does. Three calls are exceptions: `ui.toast`, `ui.log`, and `ui.status` don't reject, so this method can't make them fail in the mod.